**Q: Okay, I created my MCP tunnel in the Claude Console. Which values do I need from it, and where do they go for the local Docker Compose test?**

Open the tunnel and look at its **Connection** section. Copy the **Domain**, which resembles `abcd1234.tunnel.anthropic.com`, and the **Token**, which appears after you click the eye icon and has the form `eyJ...`.

The quickstart for MCP tunnels on Claude Platform (research preview) first creates `config` and `data` folders under `mcp-tunnel`, then stores both values in environment variables. On macOS or Linux:

```bash
mkdir -p mcp-tunnel/{config,data}
cd mcp-tunnel
export TUNNEL_DOMAIN=YOUR_TUNNEL_DOMAIN_HERE
export TUNNEL_TOKEN='eyJ...'
```

PowerShell users assign `$env:TUNNEL_DOMAIN` and `$env:TUNNEL_TOKEN` instead.